A journalist writing about AI and low-wage work asks why an organizing group would bother with its own chatbot when facts about pay and rights can be found in many places. Ai-jen Poo, Co-founder and President of the National Domestic Workers Alliance (NDWA), gave her view when Anthropic asked about NDWA's bigger goal beyond helping workers negotiate. NDWA built Ask Aya, an AI support tool on Claude, for nannies, house cleaners, and home care workers, who often work in isolation. Poo said: "Anybody can get information. It's about what that information leads you to, and what we're trying to lead people to is each other." In her account, information is not the end point; NDWA's aim is to connect workers with one another, because community achieves a different level of impact.